**Q: I keep mistyping the scope names for Zoom room templates. What exactly are they for the Conference Room Connector?**

Watch the plurals: the resource is `rooms_template` for a single template and `list_rooms_templates` for the list. The Zoom plugin's granular scopes reference, in Anthropic's knowledge-work-plugins repository, gives these scopes for Conference Room Connector (CRC) room templates. Getting one uses `crc:read:rooms_template`, listing them uses `crc:read:list_rooms_templates`, creating one uses `crc:write:rooms_template`, updating one uses `crc:update:rooms_template`, and deleting one uses `crc:delete:rooms_template`. Every one of them ends in `:admin` or `:master`, which gives full strings such as `crc:write:rooms_template:admin` and `crc:read:list_rooms_templates:master`.